**Checks before letting Claude call tools from a script**

An agent that marks its tools `strict: true`, or that restricts Claude to a single tool call per response through the `tool_choice` setting `disable_parallel_tool_use`, relies on options that don't carry over when Claude calls tools from a script. Nor is there a way to use `tool_choice` to require that a tool be called from within the script. These restrictions, current as of October 2026, apply to programmatic tool calling, the Claude API feature in which the code execution tool runs a Claude-written script that calls your tools.